For an in-house team with wide commercial or regulatory responsibilities, the suggested setup starts with the Federal Register, covering all agencies of interest. It then takes in SEC RSS, CFPB, DOJ Antitrust and DOJ Main, FCC and DOL, with BIS followed by page watch and OFAC by email. Outside the US it includes the European Commission Press Corner and the UK's FCA, while IAPP and Lexology are added as aggregators. Anthropic's claude-for-legal regulatory-legal plugin offers this as the broad commercial / regulatory starter pack in its reg-feed-watcher source catalog.